A microbiologist has a result she did not expect and a favorite explanation she suspects she likes too much. She wants AI's help in thinking it through without letting it pick her next project.

Claude Academy's AI Fluency for Scientists course (beta) sketches a way to take turns on exactly this kind of work:

1. The scientist notices a gap or a surprising result.
2. The AI suggests possible explanations.
3. The scientist drops the weak ones and adds what only she knows.
4. The AI argues against her favorite.
5. The scientist chooses the question worth pursuing.

She opens and closes the sequence, and the AI widens and challenges it in between. These turns are illustrative examples from the course, not data from Anthropic's report on how researchers use Claude.